To see who can message a Discord bot connected to Claude Code, a user can request a status report from the Discord plugin. The report counts allowed senders and lists them by display name or snowflake (Discord ID). It counts pending pairings and shows their codes and display names if there are any. It also names and explains the DM policy, counts the guild channels opted in, and says whether the token is set, displaying the first 6 characters masked when it is. Claude is instructed to produce this when the `configure` skill runs without arguments:

```
/discord:configure
```